**Postmortem: refusals kept arriving after we enabled fallbacks**

*Background.* Our C# support bot calls `claude-sonnet-5-5` on the Claude API. To keep declined requests from ending the turn, we added the beta server-side refusal fallback to the beta messages call:

```csharp
Fallbacks = new Default(),
Betas = ["server-side-fallback-2026-07-01"],
```

*What happened.* We deleted our refusal branch in the same commit, and some users then reached a dead end with no notice from the bot.

*Cause.* We assumed that `new Default()`, the API's `"default"` form, covers every decline. It re-serves a request within the call only if the decline's category has a recommended fallback model. Declines in the remaining categories still come back as refusals.

*Fix.* The branch is back, and it logs the reason:

```csharp
if (response.StopReason == "refusal" && response.StopDetails is { } details)
{
    Console.WriteLine($"{details.Category?.Raw()}: {details.Explanation}");
}
```

*An alternative we examined.* The array form names the fallback model explicitly and takes the identical beta string. Two details surfaced. A bare `[...]` assigned to the request's `Fallbacks` does not compile, so the list goes inside `new(...)`. Our first candidate, `claude-opus-4-8`, was also ineligible, because a `claude-sonnet-5-5` request may name only `claude-sonnet-5`:

```csharp
Fallbacks = new([new("claude-sonnet-5")]),
```

If the bot moves to `claude-sonnet-5-6`, the permitted names become `claude-sonnet-5-5` and `claude-sonnet-5`, and nothing else.

*Scope.* Either form is documented only for the Claude API and Claude Models on Google Cloud (Anthropic managed).